A practice manager preparing a staff meeting has to explain, in a sentence, when the clinic's doctors are meant to use the chart summary tool in their records system. Kyna Fong, CEO and Co-Founder of Elation Health, gave the purpose of that tool, Clinical Insights, in Anthropic's customer story: "Clinical Insights was built to tackle the hardest part of chart review in primary care, pre-visit prep and in-visit review, when clinicians need instant clarity on what's changed and why it matters." Her statement names two moments. One is preparation before the patient arrives, and the other is review during the appointment itself. The manager can tell the staff that the feature, which runs on Claude Haiku 4.5 inside Elation's electronic health record, was designed for both.